**We've run a handful of AI pilots in our stores and none of them spread. What does Anthropic say it takes to get past that stage?**

Anthropic's guide "The Enterprise AI Transformation Guide for Retail" argues that moving beyond isolated pilots to AI-native operations requires reimagining entire workflows around AI capabilities. Implementing point solutions, meaning tools that each address one narrow task, is the approach the guide says organizations have to move away from. It also describes how adoption spreads: organizations that achieve breakthrough results in one function use those wins to catalyze adoption across the enterprise. In the guide's view, then, a strong result in a single function serves as the lever for bringing other functions along.